**Q: What's the simplest way to get a full input token count, cached tokens included, out of Claude Code's OpenTelemetry data?**

It depends on which signal you collect. The plain input counts exclude prompt cache reads and writes, and there are three ways to get the inclusive total that the OpenTelemetry GenAI semantic conventions recommend:

* **Traces:** read `gen_ai.usage.input_tokens` from the `claude_code.llm_request` span. This needs Claude Code v2.1.331 or later.
* **That span or the `api_request` event:** sum `input_tokens`, `cache_read_tokens`, and `cache_creation_tokens`.
* **Metrics:** sum the `"input"`, `"cacheRead"`, and `"cacheCreation"` types of `claude_code.token.usage`.

The first option needs no arithmetic. The two sums are the way to go on earlier versions or when you don't export traces.